**Q: I just installed a Claude for Legal plugin. How do I get it to review contracts the way my team does rather than generically?**

Start with the cold-start interview, which is the first thing to run in any plugin. The Claude for Legal plugins are reference templates, and the interview is their customization mechanism. It asks how your practice works, reads your seed documents, and writes a practice profile that every other skill reads from.

For commercial contracts, the command is:

```
/commercial-legal:cold-start-interview
```

The README says that running it with five signed MSAs (master services agreements), your playbook and your escalation matrix will make the review skills "noticeably sharper."